# When a marketplace is reported as `inline`

A plugin installed from the `org-plugins/` directory or from `allowedPluginMarketplaces` in Claude Desktop on third-party (3P) is reported to Anthropic with `inline` where a marketplace name would be. Other marketplaces are named: those in the device's Claude Code managed settings, plus, within Code sessions, those added by the user or listed in a project's Claude Code settings. The names of plugins, skills, and slash commands are sent as well. All of this data travels in Claude Code's usage telemetry, which falls under non-essential telemetry.